**An "invalid `owner/repo`" failure when adding a Claude Code marketplace by hostname**

Typing a host and path with nothing in front, as in `gitlab.example.com/team/plugins`, causes a failure when you add a plugin marketplace in Claude Code. The argument is rejected as an invalid `owner/repo` shorthand by `claude plugin marketplace add`. There are two fixes: put `https://` in front, or pass a local path. For a self-hosted git host, also append `.git` so the repository is cloned.

```bash
claude plugin marketplace add https://gitlab.example.com/team/plugins.git
```